**Q: Typing long numbers like 64000 in Claude Code environment variables makes me miscount zeros. Can I write them more readably, or does it have to be raw digits?**

You can usually write them more readably. Claude Code's numeric environment variables, the ones that hold timeouts, token budgets, retry counts and similar values, understand digit separators and scientific notation. Write `64_000` and Claude Code reads 64000. Write `2e3` and it reads 2000.

There is one exception to watch for: some variables are documented as taking plain digits only. For those, spell the number out in full, such as `64000`, with no underscore and no exponent. Check the description of the particular variable before you use the shorter spellings.